**Which web tool takes which option in a birdwatching assistant**

A birdwatching app needs its agent to search near the user, read only modest amounts of each species page, and stay off certain sites. The developer is unsure where each option belongs.

In Claude Managed Agents (beta header `managed-agents-2026-04-01`), these options sit on the `web_search` and `web_fetch` entries in the `configs` list of the agent toolset. Both entries accept `enabled` and `permission_policy`. Both also accept a domain list: `allowed_domains` names the only hosts the tool can reach, and `blocked_domains` names hosts it cannot reach. `user_location` belongs to `web_search` alone, and `max_content_tokens` belongs to `web_fetch` alone. With the Python SDK:

```python
agent = client.beta.agents.create(
    name="Birding Agent",
    model="claude-opus-5-6",
    tools=[{
        "type": "agent_toolset_20260401",
        "configs": [
            {"name": "web_search",
             "blocked_domains": ["ads.example.com"],
             "user_location": {"type": "approximate", "country": "US",
                               "timezone": "America/Los_Angeles"}},
            {"name": "web_fetch",
             "allowed_domains": ["example.com"],
             "max_content_tokens": 50_000},
        ],
    }],
)
```